Marcus rolled out his company's Claude Code extension last week, yet on one laptop it seems to act after a developer's personal extensions instead of before them. He has been guessing from behavior.

The debug log answers the question directly. These extensions are mods, plugins that run code inside Claude Code, and each one loads in a tier. On that laptop Marcus should start a session with `claude --debug` and search the debug log for the mod's id.

If he finds `hooks module acme-guard@acme-tools loaded` with `tier prepend`, the mod counts as the organization's and runs first. If the same line has `tier user`, Claude Code treats it as a user's mod, and a second line reports that the managed ordering list passed it over:

```text
prependPlugins names acme-guard@acme-tools, which is not an enabled managed plugin with a hooks module; skipped
```